Tomasz builds yield-forecasting tools for orchards and wants to run agents from a server of his own, working against the company's Git repositories. He can't tell how to get started, though a colleague mentions that another group in the company already uses it.

What he describes is self-hosted Claude Managed Agents, and it requires access. There are two ways in. If no access has been arranged, the request goes to the company's Anthropic account team.

The colleague's remark suggests the second way. If Tomasz belongs to a Claude Console organization that already has access, he signs in to the Claude Console at https://platform.claude.com and switches to that organization. He then reloads the documentation page for self-hosted Claude Managed Agents that he had open.